**Worked example: a recruitment plan for a trial that enrolls children**

Suppose a team is writing a protocol for a hypothetical trial that enrolls children through outpatient clinics and offers gift cards. The team uses the NIH/FDA protocol template from Anthropic's Clinical Trial Protocol skill, found in the anthropics/healthcare GitHub repository, and has reached Section 5.5, "Strategies for Recruitment and Retention."

The writers start with logistics, which the template lets them place in Section 5.5 or in the manual of procedures (MOP). They record outpatient clinics as the origin of their participants; other options the template mentions are an inpatient hospital setting, a student health service and the general public. They add the anticipated accrual rate, the anticipated number of sites and participants inside and outside the U.S., the recruitment venues, and how potential participants will be identified and approached.

For outreach, the team plans local flyers and contact with patient advocacy groups. Naming these types of strategy is enough, because the template does not need the specific names of where advertisements may appear. A national newspaper and social media are its other examples.

Children are on the template's non-exhaustive list of vulnerable participants, alongside pregnant women, prisoners, cognitively impaired participants, employee volunteers and those who lack consent capacity, including the mentally ill. The team therefore justifies including children, justifies the recruitment strategy, describes safeguards and refers to OHRP guidelines in choosing the study population.

The gift cards come last. The template asks for the amount, form and timing of compensation relative to study activities, with any non-financial incentives included. Because the participants are minors, the writers state whether the minor or the parent/guardian receives the card. A trial of incapacitated adults would instead state whether payment goes to the participant or to a legally authorized representative or guardian.